Claude Tag admin settings were reorganized, according to the changelog for Claude Code 2.1.302, so that Claude's access is arranged in four tabs: Bundles, Connectors, Skills and plugins, and Channels. The same changelog entry reports better repository search in those settings. The search covers up to 100 connected GitHub accounts, and it finds private repositories past the first 5,000 of a GitHub App install.